Trying to empty a customer-held Enterprise Frontier Safeguards (EFS) bucket on Amazon S3 runs into a denial under `slab/` and `safeguards-data/slab/`. There, `s3:DeleteObjectVersion` is refused for every principal, so no request can erase a version for good, although lifecycle expiry continues to clear versions on its own schedule. Before the bucket can be emptied, one bucket policy statement created by the Terraform setup has to be removed: `NobodyHardDeletesSlabVersions`.